Industry Overview is the title that the initiating-coverage skill's equity research report template gives to pages 26-31 of an initiation report. The template, `report-template.md`, sits in the equity-research plugin of Anthropic's anthropics/financial-services GitHub repository. The overview has four parts, in this order: Industry Definition & Market Size, Competitive Landscape, Total Addressable Market, and Industry Dynamics.